A platform engineer for an online furniture store starts a setup script expecting Claude Platform to generate an encryption key that the store can then manage. The order runs the other way. With a customer-managed encryption key (CMEK), the key is created first in the store's own cloud key service, and the Admin API then registers it as an external key.

Three services can hold the key, and the `type` value inside the `provider_config` argument names the one in use. AWS KMS uses `"aws"`, Google Cloud KMS uses `"gcp"`, and Azure Key Vault uses `"azure"`.

The engineer creates the key in one of those services and keeps the values its setup steps say to copy. For an AWS KMS key, the Python SDK's `client.organization.external_keys.create` call then receives `provider_config={"type": "aws", "kms_arn": "<key-arn>"}`.